A hotel-booking service written in Ruby builds its Claude API client in one initializer. The team wants the settings for how calls are recorded to sit there too, stated explicitly next to the client, so a reviewer can read them in one line.

In the Anthropic Ruby SDK, OpenTelemetry tracing is configured on the client itself. `Anthropic::Client.new` accepts an `open_telemetry:` option whose value is a hash. Its keys include `tracer_provider:`, which names the OpenTelemetry tracer provider (the object that handles spans, the records of traced operations), and `traces:`, a nested hash of trace settings.

```ruby
client = Anthropic::Client.new(
  open_telemetry: {
    tracer_provider: OpenTelemetry.tracer_provider,
    traces: {content_mode: :content}
  }
)
```

Here `OpenTelemetry.tracer_provider` is passed as the provider, and the content mode is set to `:content`. The team registers its tracer provider before the first booking-related call that should be traced.